**A teammate says the Claude Go SDK can't transform a hand-built map schema, and that only the Python and TypeScript SDKs offer that for structured outputs. True?**

Your teammate is mistaken, with one condition: the Go option is on the beta API. Structured outputs make Claude's response follow a JSON schema, and in Go you can write that schema as a `map[string]any`. To have the Claude Go SDK transform such a map, run it through `BetaJSONSchemaOutputFormat()` on the beta API.

The other route in Go places the map directly in the `Schema` field of `anthropic.JSONOutputFormatParam`, inside `OutputConfig`, for `client.Messages.New`. Python's raw-schema transformer is `transform_schema()` from the `anthropic` package, while TypeScript's `jsonSchemaOutputFormat()` transforms by default.